**SDK spellings of `thinking`, `display`, `max_tokens` and `budget_tokens`**

These Messages API fields, used when configuring or migrating thinking for Claude Opus 5.6, have different names in some SDK languages:

| API field | Ruby | Java, PHP | C#, Go |
|---|---|---|---|
| `thinking` | | | `Thinking` |
| `display` | `display_` | | `Display` |
| `max_tokens` | | `maxTokens` | `MaxTokens` |
| `budget_tokens` | | `budgetTokens` | `BudgetTokens` |

A filled cell marks a differing name. The last row is useful for finding code to remove, since Claude Opus 5.6 rejects thinking budgets with a 400 error.